**How Claude Desktop on 3P behaves when the Claude CLI binary fails to download**

Some failures in Claude Desktop on third-party (3P) leave the app window looking healthy. When the app opens normally but chats, tasks, and Code sessions won't start, the two things to examine are a failed download and the device's endpoint security software. One of the downloaded components is the Claude CLI binary, the agent helper. What users notice when its download fails depends on what the device already has.

**No earlier version is present.** Sessions in the Claude tab fail to start. The message is **Couldn't download Claude Code**, **Couldn't install Claude Code**, or "Host Claude Code binary not available. Check that the download completed."

**An earlier version is present.** Sessions in the Claude tab keep running on that version, so the failure is easy to miss. A message in the claude.ai import wizard can be the first sign. The earlier version must stay on the device, since conversations and tasks rely on it until a download succeeds.

**An earlier version is present but too old.** Claude Desktop 19.28495.1 or later sets a minimum for this fallback. Conversations and tasks run on an earlier version only if it is Claude Code 2.1.308 or later. A successful download in Claude Desktop 3.1623.4 or later places a qualifying version on the device. When the device has only an older version, conversations and tasks fail to start, just as they do on a device that has no binary at all.